# How to prepare a host for a Claude Code self-hosted runner

A runner is the process that executes Claude Code cloud sessions in a self-hosted environment, a public beta feature on Team and Enterprise plans. Work through these checks before starting one.

1. **Pick the platform.** Use a Linux or macOS host or container. If the only machine available runs Windows, run the runner in a Linux container, since Windows isn't supported as a runner host. Developers' own workstations aren't constrained by this, as they start sessions from claude.ai in a browser.

2. **Open outbound HTTPS.** Allow `api.anthropic.com`, your git host for the clone, and, for installing Claude Code, `claude.ai` together with the download hosts it redirects to.

3. **Synchronize the clock.** It must track real time; NTP is one way to do that.

4. **Install the software.** You need Claude Code v2.1.224 or later, from any standard install method. There is no separate runner download: the runner is part of the standard `claude` binary, and older versions don't recognize the `self-hosted-runner` subcommand. Install Git 2.24 or newer too, noting that some git options for production deployments need newer versions.

5. **Choose a test repository.** Either a public one works, or one that this host can clone by its HTTPS URL without being asked for credentials. Having only an SSH key falls short, because the runner uses the `https://` URL unless you rewrite git URLs to clone over SSH.

6. **Verify.**

   ```bash
   claude self-hosted-runner --help
   ```

   Runner usage text listing `--environment-secret-file` means that the host is ready. General `claude --help` output means that the version predates 2.1.224, so update Claude Code or rebuild the container image.